**Q: I keep seeing two kinds of authorization around MCP elicitation. What's the difference?**

They connect different parties, and only one is required. In the 2026-07-28 Model Context Protocol (MCP) specification:

- **MCP authorization** is the required OAuth flow between the MCP client and the MCP server.
- **External (third-party) authorization** is optional and runs between the MCP server and a third-party resource server. It is initiated through URL mode elicitation, the mode in which a server directs the user to an external URL.

The first covers the client's access to your server, and the second gives your server access to an outside service on the user's behalf. URL mode elicitation cannot stand in for the first: servers MUST NOT rely on it to authorize users for themselves.